**Q: I'm new to this field, and I assumed that companies like Assembled want AI to replace human support agents entirely. Am I wrong?**

In Assembled's case, yes. Co-founder John Wang said in Anthropic's case study of the company, whose Assist product uses Claude: "Even the leading AI companies still use human agents for their own support. The key insight isn't replacing humans, but transforming how they work." He named three things that Assembled focuses on: identifying which tasks AI should handle, how to escalate effectively, and where human expertise adds the most value. Assembled Assist is built to coordinate AI and human efforts.